An engineer on a hotel-booking assistant has tracing records printing for every Claude call made from TypeScript. When he inspects the outgoing HTTP requests, though, they carry no header identifying the trace, and he is about to attach one by hand.

The gap comes from the OpenTelemetry setup. `TracerProvider` from `@opentelemetry/sdk-trace` registers no propagator, the component that writes trace context into request headers. The Anthropic TypeScript SDK sends the `traceparent` and `baggage` headers using whichever propagator is registered globally, so the application has to register one itself, separately from the provider, with `propagation.setGlobalPropagator`:

```typescript
import { propagation } from "@opentelemetry/api";
import {
  CompositePropagator,
  W3CBaggagePropagator,
  W3CTraceContextPropagator,
} from "@opentelemetry/core";

propagation.setGlobalPropagator(
  new CompositePropagator({
    propagators: [new W3CTraceContextPropagator(), new W3CBaggagePropagator()],
  }),
);
```

Once this call is added next to `trace.setGlobalTracerProvider`, the SDK supplies those headers and the hand-written header code is unnecessary.